**Q: We're writing an onboarding email and would love a "Connect to Claude" button. Is there a link we can point it at, or do people have to type our MCP server address by hand?**

There is a shareable link whichever way you distribute the server, and it works in an onboarding email, a **Connect to Claude** button, or your own docs.

If the server is listed in Anthropic's directory, use its directory link, `https://claude.ai/directory/connectors/SLUG`, with your listing's slug. If it isn't listed, use a custom connector install link, which opens Claude's **Add custom connector** dialog with the name and URL already filled in for the user to confirm. People can also add a custom connector by entering the URL manually.